**Q: A coworker told me the CockroachDB plugin for Claude Code comes with just four skills, one for each area it covers. Did he get that right?**

No, the count is much higher. The CockroachDB plugin ships with 22+ structured skills spread across 9 operational domains. Your coworker may be thinking of the four domains that the plugin's marketplace listing describes by name: onboarding and migrations, observability and diagnostics, operations and lifecycle, and security and governance. Each of those named domains covers several topics. Operations and lifecycle, for instance, includes cluster provisioning, maintenance, upgrades and health reviews, while onboarding and migrations includes MOLT fetch, replicator and verify.